# Briefing: Delaware matters in the claude-for-legal claim-chart skill

**Subject.** The claim-chart skill, in the litigation-legal plugin of Anthropic's claude-for-legal GitHub repository, charts the elements of civil claims against evidence. Delaware is one of three states, with New York and California, whose formulations it offers without being asked.

**Breach of contract.** Where the general baseline counts 4 elements (contract, performance, breach, damages; CACI 303), the skill counts 3 for Delaware. They are contractual obligation, breach and damages, and causation is folded into breach. The authority given is *VLIW Tech., LLC v. Hewlett-Packard Co.*, 840 A.2d 606 (Del. 2003). A claim for specific performance brings in what the skill calls a "5th element": no adequate remedy at law.

**Fraud.** The baseline runs to 9 elements, often condensed to 5. For Delaware the skill uses 5 elements under *Stephenson v. Capano Dev.*, 462 A.2d 1069 (Del. 1983). California's CACI 1900 also has 5, with reliance being "justifiable", while New York demands particularity in pleading under CPLR 3016(b) and treats scienter as its own element.

**Breach of fiduciary duty.** The baseline is fiduciary duty, breach and damages. The skill describes Delaware's as "the most-developed body of fiduciary-duty law", citing *Aronson v. Lewis*, *Cede & Co. v. Technicolor* and *In re Trados*. Claude is to default to the Delaware formulation whenever the matter concerns a Delaware entity, whichever forum hears it.

**What the reader of the chart sees.** If a state's formulation differs materially from the baseline, the chart begins with a one-line callout built on this template:

> **Jurisdiction note:** You told me this is a [DE/NY/CA] matter. Here's how [jurisdiction]'s formulation differs from the baseline: [divergence]. The chart below uses the [jurisdiction] formulation. If that's wrong, say so and I'll reload.